**Why a server span stays out of the token sum**

One Claude API request produces several OpenTelemetry spans, and more than one of them can carry the same tokens. A query that includes an API span such as the `anthropic.messages.create` server span alongside the model requests beneath it can therefore overcount. Counting each token once means adding `gen_ai.usage.input_tokens` and `gen_ai.usage.output_tokens` from just three API span types:

- `anthropic.model_request`
- `anthropic.compaction`
- `anthropic.session.outcome_evaluation`